**Questions analysts ask about scoping and reconciling plugin usage**

These answers concern `GET /v1/organizations/analytics/plugins`, the beta Claude API endpoint that reports an organization's plugin installs and invocations.

*How do several filters combine?* Each `filter[]` entry has the form `dimension:value`. Entries that repeat a dimension are alternatives (OR), and entries on different dimensions must all hold (AND). The request below matches either of two members, limited to Cowork:

```http
GET /v1/organizations/analytics/plugins?date=2026-03-10&filter[]=user_id:{id1}&filter[]=user_id:{id2}&filter[]=product:cowork
```

A request may hold 100 entries at most. Dimensions other than `plugin_name`, `product`, `rbac_group_id` and `user_id` return 400.

*What form do filter values take?* A `user_id` is the tagged id beginning `user_`, as responses emit it. An `rbac_group_id` is either the tagged `rbac_group_...` id, also emitted by the spend-limits API, or the bare group UUID. Letter case is ignored for `plugin_name`.

*Why do the rows from `group_by[]=rbac_group_id` exceed the organization total?* Users count toward every group they held at any moment of each covered UTC day, so groups can overlap and their sum can be higher.

*Can the `anthropic-skills` row serve as a measure of skill use?* It cannot do so reliably. Chat and cloud sessions almost never contribute to it, so it may decline purely because work moved there, for instance after Chat and Cowork unified (Cowork's features inside claude.ai chat) was turned on.

*Is the missing skill activity in `third-party`?* No, because that row holds plugin activity whose plugin name was not provided. Skill use recorded with no plugin is absent from every row of this endpoint, and outside Claude desktop app sessions that can include skills enabled on a member's account. The analytics `/skills` endpoint tracks skill use.